Microsoft's OpenSSH Server 9.5 lets a Claude Desktop SSH session's task keep running on a Windows remote machine after the connection closes. An SSH session runs Claude Code on that remote machine. With a different version, or a different SSH server, keep Desktop connected while the task runs. The exception is an SSH server that you know lets a program outlive the connection that started it.